**I assumed that if I tell Terraform to destroy an `anthropic_workspace`, it just goes ahead like with most resources. Is that how it works?**

Not by default. In the Anthropic Terraform provider, the `anthropic_workspace` resource has a Boolean argument, `deletion_protection`, that defaults to `true`. While it is `true`, Terraform refuses to destroy or replace the workspace. Either action archives the workspace.

Getting past the protection takes two steps in order. First set the argument to `false` and apply that change:

```terraform
resource "anthropic_workspace" "example_workspace" {
  name                = "Workspace Name"
  deletion_protection = false
}
```

Once that apply has gone through, the destroy or replacement can proceed.